Two engineers are chasing a bug in a checkout page together, with Claude Opus 5.5 suggesting fixes. After every question they sit and watch the answer stream in, and the pauses break their concentration. One of them asks whether the model can write any faster.

Fast Mode on Claude Opus 5.5 is meant for this kind of session. According to Anthropic, Fast Mode prioritizes speed and offers up to 2.5x faster output token generation. The figure is an upper bound, and it concerns how quickly output tokens are produced. Anthropic names three uses: rapid iteration, live debugging, and interactive agents where output speed results in a better user experience. The engineers' work is live debugging. On October 22, 2026, Anthropic said that Fast Mode on Claude Opus 5.5 was generally available for customers using Claude Models on Google Cloud (Anthropic managed).